**Which endpoints can stay open on a port I've routed through an MCP tunnel?**

Our service (Claude Enterprise) serves MCP, OAuth endpoints and a metrics page on one port. OAuth obviously can't all sit behind a login.

**Answer:** A route exposes each path on its internal host and port, so the default is to require authentication on every path. When an endpoint has to work without authentication, its kind decides where it goes:

- **OAuth metadata, token, or registration endpoint:** it can stay open on the route's port.
- **Anything else**, such as health, metrics, or an MCP server with no sign-in: keep it on a port that has no route.

In your case, the OAuth endpoints of those three kinds can stay. Either require authentication on the metrics page or move it to an unrouted port.